# Questions about the AWS side of Claude Desktop on 3P with Amazon Bedrock

**Must the AWS setup be repeated for each authentication approach?**
No. An administrator sets up AWS for Claude Desktop on 3P once, whichever approach was chosen.

**What access does the administrator need?**
The work calls for an AWS role with three abilities: using Amazon Bedrock, managing IAM Identity Center, and holding the AWS Marketplace permissions that AWS lists in its model access documentation.

**Our Amazon Bedrock account is in AWS GovCloud (US). Can we enable Claude models there directly?**
The linked commercial AWS account comes first. Enable the models there, and afterwards enable them in the GovCloud account.

**Can employees sign in with their existing corporate credentials?**
Yes, if the organization uses Microsoft Entra ID, Okta, or another SAML identity provider. Configure that provider as the identity source for IAM Identity Center. The step is optional.

**Does federation change what we do on each device?**
It does not. The per-device steps are the same with or without an external identity source.

**What value should the permission set's Session duration have?**
Choose between 8 and 12 hours. The permission set is the IAM Identity Center object whose inline policy allows Amazon Bedrock inference for the named-profile and in-app AWS sign-in approaches. Its **Session duration** is the lifetime of each set of temporary AWS credentials, after which the app requests a new set from IAM Identity Center.

**Will raising it from 8 to 12 hours reduce sign-in prompts?**
No. How often users sign in follows the access portal session duration, not the permission set's value.